A developer at a tutoring company has a small C++ program that joins online classes and stays quiet. Now the team wants it to also greet students, notice arrivals and capture the lesson, and she wonders whether that takes several separate programs.

One program is enough. The Windows Meeting SDK architecture guide in the partner-built Zoom plugin, part of Anthropic's knowledge-work-plugins GitHub repository, says real bots typically use multiple controllers. A controller is the object that exposes one meeting feature. The guide's example function `SetupAdvancedBot()` combines five of them, for audio, video, chat, participants and recording, and gets every one from the same `meetingService`:

```cpp
meetingService->GetMeetingAudioController();
meetingService->GetMeetingVideoController();
meetingService->GetMeetingChatController();
meetingService->GetMeetingParticipantsController();
meetingService->GetMeetingRecordingController();
```

She can add features to her existing bot by fetching each controller in one setup function and configuring it in turn.